**Creating v3 after a Managed Agents regression**

A fix version, for example v3, is how a corrected prompt is shipped in Managed Agents after v2 has regressed. Every `agents.update` call produces a new immutable version, so the correction gets its own number. The new version then follows the same path as its predecessor: it is evaluated against the labelled test set, and it is promoted by updating the config that tells production callers which version to pass. Production is pointed at v3 only after those steps.